**Q: I started an app in Claude Code, but I'd rather carry on in a visual builder. Would moving to Bubble mean starting over from nothing?**

It wouldn't. Bubble's plugin listing in the Claude marketplace says you can ask Claude to import an app you started in Claude Code and then keep building on it visually. This works through the Bubble MCP, a beta connection that lets Claude create and change apps in your Bubble account. Bubble describes itself as a fully visual app builder, and it says that everything Claude builds stays visible and editable in the Bubble editor, with no code required.